Help desk tickets piled up for Amara, who administers a third-party (3P) deployment of Claude Desktop on managed Macs and Linux workstations. Engineers complained that nearly every terminal command Claude tried now waited for a click.

Claude Desktop v5.11492.5 (2026-11-13) made most shell commands in Claude Code's sandbox ask first, and that sandbox is the default on managed macOS and Linux. Amara undoes it by adding `"autoAllowBashIfSandboxed": true` to the `sandbox` block of Claude Code's `managed-settings.json`. For SSH sessions, the file to edit is the one on the host. If she has to create the file, it also needs a top-level `"parentSettingsBehavior": "merge"`:

```json
{
  "parentSettingsBehavior": "merge",
  "sandbox": {
    "autoAllowBashIfSandboxed": true
  }
}
```

One exception applies: a server (not an SSH host) that runs all of a deployment's sessions refuses to start them if its managed settings contain this key.